Tomás, a backend engineer, explained his team's escalation habits to @Claude during setup on Monday. On Thursday an outage room opens that didn't exist then, and he wonders how Claude could know any of it there.

The answer lies in how Claude Tag (@Claude in Slack) remembers. It keeps notes that it rereads at the start of every conversation: one set per channel and one shared set for the workspace. The setup skill of Anthropic's claude-tag-oncall plugin, `oncall-init`, saves into the shared set, not into the notes of the single channel where it ran.

That is why every channel starts from the setup, including new incident channels like Thursday's. Tomás does not need to repeat the setup or paste the team's context into the new room.